**Collaborative Apps guide (Zoom plugin)**

Collaborative Apps is a use-case guide inside the Zoom plugin, a Claude plugin kept in the partner-built folder of Anthropic's knowledge-work-plugins repository on GitHub. The guide covers collaborative Zoom Apps, which it defines as apps in which multiple meeting participants interact with the same shared state simultaneously. It sums up the idea as "like Google Docs for Zoom meetings". Its examples of such apps are shared whiteboards, polls, text editors and dashboards.